Tomasz moved his event-ticketing service to a new server, and now it rejects every notification from Zoom as untrusted. His code is failing the webhook signature check, which compares the `x-zm-signature` header with a value computed from a secret and the message body. The "Meeting Details with Event Subscription" guide in the partner-built Zoom plugin for Claude gives two causes for an invalid signature: a wrong secret or a modified payload. Its sample shows why, since both feed the calculation:

```javascript
const payload = `v0:${timestamp}:${JSON.stringify(req.body)}`;
const expected = `v0=${crypto
  .createHmac('sha256', process.env.ZOOM_WEBHOOK_SECRET)
  .update(payload)
  .digest('hex')}`;
```

The guide's solution is to verify that WEBHOOK_SECRET matches the app configuration. Tomasz compares the secret set on the new server, which the sample reads from `ZOOM_WEBHOOK_SECRET`, with the one configured for his Zoom app.